A platform engineer is tired of pasting a long block of agent definitions into his command line, so he saves it as `agents.json` and passes the path to Claude Code. It fails:

```
Error: --agents takes a JSON object, or a file path only with --print (-p)
```

Claude Code's `--agents` flag takes a JSON object. It accepts a file path only together with `--print`, whose short form is `-p`. To keep using the file, he adds that flag:

```
claude --agents agents.json -p "Review the latest changes"
```

Without `--print`, he has to pass the JSON object itself as the value of `--agents`. Two related errors can follow. `Error: --agents file not found` tells him to check the path, and `Error: Invalid --agents configuration:` tells him to check the agent configuration he supplied.